A developer on a customer-support assistant suspects that her prompt template is filled in wrongly. She wants to see the exact text that leaves her Python app for the Claude API, and she plans to paste the output into a public forum to ask for help.

The Anthropic Python SDK shows that text when its log level, controlled by the `ANTHROPIC_LOG` environment variable, is `debug`:

```bash
export ANTHROPIC_LOG=debug
```

The `info` level logs one line per request. The `debug` level logs request bodies as well, which puts her prompts into the log where she can inspect the filled-in template.

The forum plan has to go. Debug logs from the SDK can include credentials, so she must keep them private.